Dashboards filtering on `claude-code-desktop` could stop matching Code session data after a third-party (3P) deployment updated to Claude Desktop v6.28899.2, dated 2026-11-19. Filters on `cowork` were not affected, because Chat and Cowork went on sending that name to the collector. Code sessions, however, now reported the organization's own `service.name` in place of the old one whenever it was set in `otlpResourceAttributes`.